**Comparing two Sonnet versions fairly**

To roughly match the intelligence that Claude Sonnet 4.6 delivered at `high` effort, a migrating developer can run Claude Sonnet 5 at `medium`. Matching what Claude Sonnet 4.6 delivered at `max` takes about `high` on Claude Sonnet 5. Identical labels for the effort parameter therefore do not mark equivalent settings across these models. In a benchmark, the quantity to line up is the thinking length actually observed.